The design-space-explore skill in Anthropic's Claude for Manufacturing plugin tells Claude to report progress while a batch of CAD variants is running, rather than returning nothing until the whole batch completes. Applying and verifying a parameter set is not instant, and even a few dozen variants can run for minutes. Without progress reports, a stalled CAD connection and one that is slow but working look identical from the outside.